A tutoring service went back to version 0.16.x of its agent server. Students who reopen conversations from yesterday now get failures.

Releases 0.16.x and earlier of self-hosted Claude Managed Agents can't always continue a session that the newer release served, so the immediate fix after such a rollback is to start a new session. The error tells the team whether an earlier session is recoverable.

A session that hits `model_request_failed_error` on every turn can continue after the next upgrade. On the Claude API its text is `The block is bound to a different conversation`, and on other providers it is `the model request failed with status 400`. A session that shows `unknown_error` has ended and can't continue.